**A small, uniform scale error in converted Claude coordinates**

When all converted coordinates are off by a slight factor, the divisor deserves a look. Take an image that a standard-tier Claude model resizes to 1456×819: Claude perceives it at 1456×840, yet the correct height for normalizing or rescaling y values is 819. The extra 21 rows hold no content. They exist because Claude fills every image, resized or not, out to a multiple of 28 pixels along its right and bottom edges, a step called padding.